**Are progress updates counted as thinking on the Claude API?**

*I've been filing progress updates under "reasoning" in my usage reports, assuming `thinking_tokens` covers them. Correct?*

That assumption is wrong: `thinking_tokens` excludes progress updates. On the Claude API, progress updates are counted in `usage.output_tokens`, the billed total for a response, and they count there at their full length. The field `usage.output_tokens_details.thinking_tokens` reports just the portion of that total that went to thinking. So if your report subtracts `thinking_tokens` from `output_tokens` and labels the remainder as answer text, any progress updates in that response are part of the remainder. Label that column accordingly.